Error handling for Claude JSON outputs that watches only for a 429 `rate_limit_error` with code `schema_compilation_rate_limit_exceeded` will miss the condition on two platforms. When an organization runs out of its share of schema compile time there, the status is 529. The platforms in question are Claude Models on Google Cloud (Google managed) and Amazon Bedrock.